**Staying informed about Anthropic's crawler guidance**

Site owners who manage access for ClaudeBot, Claude-User and Claude-SearchBot may want to hear when Anthropic's published guidance on web crawling changes. Notifications are offered for substantial changes to the Claude Help Center article that describes these bots and how to block them. To receive them, an owner follows the link in that article and completes the form it leads to.